**Briefing: the 3D CAD Converter plugin for Claude**

3D CAD Converter is a plugin listed in the Claude marketplace, at claude.com/marketplace/plugins/3d-cad-converter. Its purpose is to let an AI agent operate 3D CAD Converter on a Windows PC and change 3D and CAD (computer-aided design) files from one format to another. The listing names STEP, IGES, STL, OBJ, FBX, glTF and 3MF, and it leaves the list open by adding "other 3D/CAD files."

*Where it runs.* The platform that the listing names is a Windows PC. According to the listing, the plugin runs locally on the user's files.

*What comes with it.* Two components are included. The first is Cad Converter, which carries the label "Runs on your computer." The second is contenta-cad.

*How conversion is done.* The contenta-cad component converts 3D CAD files and mesh files. It does so with the 3D CAD Converter CLI, meaning the product's command-line tool, and the name of that tool is `cadconvert`.

Four similar names are involved, and each refers to a different thing. 3D CAD Converter is the name on the marketplace listing. Cad Converter and contenta-cad are the two items included in the plugin. The last name, `cadconvert`, belongs to the command-line tool that contenta-cad uses, and it is not listed as a third component.